A new backend engineer, Wen, has joined a small team that builds billing software. She finds a team fact about how invoices are rounded, but she does not know whether anyone has confirmed it lately. She also worries that her AI agent might start on a bug that a colleague has already picked up.

KoalaFix, a connector in the Claude marketplace that gives a software team one shared memory across its AI tools, covers both concerns. In its memory, facts show who checked them and when, so Wen can see the name of the person who confirmed the rounding fact and the time they did it. Agents can also see who is working on what. The `verify` tool is how someone marks that a fact's source still holds, and the `work` tool is how a task gets claimed and overlapping work gets seen.